Mac users who want to eject an external drive without closing Claude got help in an update dated 2026-11-12. Claude now tries to let go of the drive a short time after a command that ran on it finishes, which is meant to make ejecting possible with the app open. The improvement was listed under Cowork in Claude Desktop v5.11492.0.